**Getting schema-conforming JSON from the Claude API**

When an application needs Claude's answer itself to match a given JSON schema, the feature to use is structured outputs. If the concern is instead the arguments Claude passes to a tool, and whether they match the JSON Schema in the tool's definition, the Messages API offers strict tool use. Developers who would rather start from a type in their own code than write a schema by hand can have the SDK generate the schema and return the response as that type, through the typed structured output helpers.